Anthropic's financial-statements skill, found in the finance plugin of anthropics/knowledge-work-plugins, names four common approaches to defining a "material" variance, meaning one that requires investigation. A fixed dollar threshold flags variances above a set amount, such as $50K or $100K. A percentage threshold flags those above a set rate, such as 10% or 15%. The combined approach triggers when either the dollar or the percentage threshold is exceeded. The scaled approach sets different thresholds for different line items based on their size and volatility.